**Bazel rebuilds when you and Claude alternate builds**

If you use Bazel 8 or an earlier version and notice rebuilds as you and Claude Code take turns, look at `PATH`. On December 14, 2026, version 2.1.347 of Claude Code altered the `PATH` that Claude uses, for the sake of a new check that refuses an `rm` of your home folder, the whole disk or a top-level system folder. The remedy is to pin your `PATH` in Bazel's config with two settings:

```
--action_env=PATH=<your PATH>
--host_action_env=PATH=<your PATH>
```